`settingSources` (TypeScript) or `setting_sources` (Python) does two jobs in the Claude Agent SDK. It selects which settings files load from the user, project and local sources, and the same list controls which CLAUDE.md files load. Changing the list to filter settings therefore also changes the CLAUDE.md files that the agent picks up.

```python
options = ClaudeAgentOptions(
    setting_sources=["project"],
)
```

This Python value governs both kinds of file.